To get ready for a project that routes customer support tickets with Claude, a developer sorts out software and authentication. Authentication means holding a credential for the Claude API. Someone working on their own machine might get it through CLI sign-in, meaning sign-in from the command-line interface, while a service might use Workload Identity Federation. The software prerequisite is an installed copy of the Anthropic SDK.